"Customers want to know there is a human on the other side they can reach if they need to," said Yasser Elsaid, explaining why people are still needed for the human aspect of support. His company, Chatbase, was making human oversight efficient with one-click confirmations when Anthropic wrote its case study, and was collaborating with Anthropic on more sophisticated methods of evaluating and optimizing AI interactions.